**Do I need to paste a VideoDB API key into my Claude chat to use the connector? And what pays for the processing?**

No key is needed in chat. The VideoDB connector for Claude uses browser sign-in, so you authenticate to your VideoDB account through the browser and leave API keys out of the conversation. As for cost, the processing uses your VideoDB credits. When you ask Claude to have the connector process a video, that work draws on the credits in the VideoDB account you connected.